Optilogic's Claude Marketplace listing names several kinds of scenario work that the supply chain platform can perform. It says Optilogic can run what-if scenario analysis on network design and sourcing models and can model the impact of tariff scenarios. The listing also says it can design and compare network strategy across sourcing, manufacturing, distribution and nearshoring scenarios.